**`content` in a computer toolset result: string or block list**

`content` on a `tool_result` for Claude Platform's `computer_toolset_20260801` takes two forms. One is a plain string, like "clicked at (x, y)" or "typed: text". The other is a list of content blocks, which is what `screenshot` returns: an `image` block whose `source` has `"type": "base64"`, `"media_type": "image/png"` and the captured PNG in `data`. In this Python example, `png_base64` is the encoded capture:

```python
click_content = "clicked at (500, 400)"

screenshot_content = [
    {
        "type": "image",
        "source": {
            "type": "base64",
            "media_type": "image/png",
            "data": png_base64,
        },
    }
]
```